One flag separates the staging and production commands for a theater's prop-inventory agent. Staging runs `ant beta:worker poll`; production runs `ant beta:worker poll --on-work ./spawn.sh`, and only production's workers fail to authenticate.

In Claude Managed Agents (beta), that flag moves responsibility for the work item's secret, the credential Anthropic issues for one session. Without `--on-work`, the `ant` CLI claims and runs sessions in a single process and passes the secret along itself. With it, the script stands between the claim and the worker. The work item arrives as JSON on standard input, and the script has to extract its `secret` field:

```bash
ANTHROPIC_WORK_SECRET="$(jq -r '.secret // empty')"
export ANTHROPIC_WORK_SECRET
```

Adding `-e ANTHROPIC_WORK_SECRET` to the script's `docker run` line then sets the value in the environment of that session's sandbox, the only sandbox that should receive it. These lines require `jq` on the poller host.